Before a school librarian adds anything new to the tools he uses, he likes to know who is behind it. He has found a plugin for Claude that helps with Google Docs work and wonders whether anyone has confirmed that its maker is who it claims to be.

The marketplace listing answers this through its developer tier. Google Docs Skills - Automations.app appears in the Claude marketplace with the tier Verified, and the listing names Automations.app as the maker. Verified plugins come from developers whose identity Anthropic has verified. The label therefore concerns who the developer is, which is exactly his question. He can find it on the plugin's page in the "Developer tier" line, next to a "Learn more" link and above the line "Made by Automations.app".